Customers can't link their organizations to a freshly created Linked billing app on Claude Platform, a beta feature. To let them in, the developer proves the app's domain and publishes the app, after which Anthropic reviews it (unless Anthropic invoices the developer's organization for API usage). Before that point, linking is restricted to the named test users, because new apps start in testing.